**New to this. When the Claude API clears a tool result, can my agent still see it somehow later?**

The content is gone from the conversation. After the beta `clear_tool_uses_20250919` edit fires (it requires `context-management-2025-06-27`), only a placeholder remains where the result was, along with the `tool_use` block recording the call and its input.

From there the agent has two options. It can work from its own notes plus whichever recent results survived the last clearing, or it can call the tool again to re-fetch the content. The first option is fine when the notes are thorough. With sparse notes, the final synthesis can miss details the agent saw but never wrote down, such as a figure in a research file it read early in the session.